A Project is one of the two kinds of working location for Claude Cowork, the other being a folder on the computer in the desktop app. It keeps its own files, instructions, and memory across sessions. The user creates a Project from Projects in the sidebar, and it can then be the place where Cowork reads context and saves finished work.